**Fable 5 in Claude Code's `/advisor`**

`/advisor` in Claude Code offered Fable 5 as an advisor again starting with version 2.1.232, released on August 13, 2026. The option applied to organizations that have Fable access. Consent for usage credits is set up through a different command:

```
/model fable
```